**Helper or hand-rolled? How should I decide when assembling live previews in Claude Managed Agents?**

Reach for the helper unless you need custom bookkeeping. Every SDK that supports event deltas (the beta preview feature in Claude Managed Agents) ships an accumulator helper that tracks the content block `index` for you, spelled `Index` in C# and Go. In Python it is `accumulate_managed_agents_event`. The Go, Java, Ruby and C# helpers also key previews by event ID, while with Python, TypeScript and PHP you keep that map yourself. The manual route works in any language: using the generated event types, hold preview text in a temporary map keyed by `(event_id, index)`, and treat the buffered `agent.message` as the record.